**Checklist for a periodic review of role grants**

Run through these items for each Google Cloud project that uses Claude Models on Google Cloud (Anthropic managed). The project is where the predefined IAM roles are granted, so its grants are the list to review.

**1. Record the highest role per principal.** The roles nest. Claude Admin (`roles/claude.admin`) includes all of Claude User (`roles/claude.user`), which includes all of Claude Viewer (`roles/claude.viewer`). Viewer consists of every `get` and `list` permission on workspace resources, and User adds every other workspace-resource permission.

**2. Ask each Admin holder which organization-level permission it uses.** Permissions checked on the Anthropic organization, `externalKeys.*` and `usageAnalytics.list` among them, are the part that only Admin has. A principal that names `messages.create`, `messages.countTokens`, or `environments.processWork` has named workspace permissions that User already provides.

**3. Treat each Viewer holder as someone who can download content.** Read-only access extends past metadata:

| Permission | Content route it authorizes |
| --- | --- |
| `files.get` | `GET /v1/files/{file_id}/content` |
| `messageBatches.get` | `GET /v1/messages/batches/{message_batch_id}/results` |
| `skills.get` | `GET /v1/skills/{skill_id}/versions/{version}/content` |

Because of the nesting, User and Admin holders can call the same three routes.

**4. Confirm whether Data Access logs are on.** The `claude.googleapis.com` service has two audit log types, Data Access and Admin Activity. A route is Data Access unless it is marked otherwise, and that default applies to the Messages, message batches, models, files, and skills routes. The three downloads in item 3 are in this group. Data Access logs must be turned on, so verify the setting before relying on those logs.